**Choosing a workspace layout on Claude Platform**

Workspaces split one Claude Platform organization into units that can each have members, API keys, and limits. Three layouts are common, and the choice depends on what has to be kept apart.

**If experiments must stay separate from live traffic, divide by environment.** A Development workspace hosts testing and experimentation under lower rate limits. A Staging workspace runs pre-production tests under limits that resemble production. A Production workspace carries live traffic with full rate limits and monitoring.

**If costs and access follow the org chart, divide by team or department.** This layout serves cost allocation and access control. Engineering might receive developer access, data science might hold its own API keys, and support might have limited access for customer tools.

**If the question is what each product consumes, divide by project.** A workspace per project or product lets its usage and costs be tracked separately.

Two checks apply before the layout is final.

*Where does the organization run?* The team layout leans on workspace roles and API keys, and both work differently on Claude Models on Google Cloud (Anthropic managed) and on Claude Platform on AWS. An organization on either platform should learn how access works there before planning its workspaces.

*How many workspaces does the layout need?* The default maximum is 1,000 per organization. Neither the default workspace nor archived workspaces count against it. A plan that requires more means contacting the account team.